# Zoom Meeting SDK: Questions and Short Answers

These answers follow the Meeting SDK forum-questions reference in the partner-built Zoom plugin for Claude, found in Anthropic's knowledge-work-plugins repository.

**How can I tell which web integration my code uses?**
Look at how the SDK is loaded and called. Code that comes from the CDN and uses `ZoomMtg.*` callbacks is Client View. An npm install that calls `ZoomMtgEmbedded.createClient()` and works with promise-based APIs is Component View.

**Which fields belong in the Meeting SDK signature payload?**
There are six: `sdkKey`, `mn`, `role`, `iat`, `exp` and `tokenExp`. The field `mn` holds the meeting number.

**My web app says "Browser doesn't support gallery view". What should I check?**
The plugin groups this message with "Join meeting failed" and "Joining meeting timeout". If you use features that need them, confirm the `crossOriginIsolated` / SharedArrayBuffer requirements. Confirm HTTPS and correct COOP/COEP headers when they are required. Also make sure that Zoom assets aren't being blocked by an ad blocker, CSP or a corporate proxy.

**CPU usage is high, or the app has to run on low-end devices. What helps?**
Reduce the number of subscribed video streams, or lower their quality, where that is supported. In Component View, make sure that no unnecessary DOM or video elements are being rendered.

**Is every performance or gallery view limitation a bug?**
No. Gallery view availability also appears under performance, and that checklist ends by confirming the constraints of the device and browser, because some behavior is expected.